`anthropic_beta` is the request-body array that carries the progress updates beta on Amazon Bedrock (bedrock-runtime). Progress updates are short notes that supported Claude models write between tool calls, and the body includes this JSON field:

```json
"anthropic_beta": ["thinking-display-updates-2026-08-18"]
```

The feature is in beta there, and likewise on the Claude API, Amazon Bedrock, Claude Platform on AWS, Claude Models on Google Cloud (Anthropic managed), Claude Models on Google Cloud (Google managed) and Microsoft Foundry.